**Fixing the roster for delegation and workflows**

When every helper in a Claude Managed Agents (beta) session should come from a roster you chose, keep delegation and dynamic workflows enabled, turn off agents defined on the fly in each, and give each its own list. Here is the resulting value of the `multiagent` field; its type, `multiagent_20261001`, isn't offered on Amazon Bedrock.

```json
{
  "type": "multiagent_20261001",
  "subagents": {
    "type": "enabled",
    "inline_agents": { "type": "disabled" },
    "predefined_agents": ["agent_01J8XkN5uT3vHpLqRfWdY2", { "type": "self" }]
  },
  "workflows": {
    "type": "enabled",
    "inline_agents": { "type": "disabled" },
    "predefined_agents": [
      { "type": "agent", "id": "agent_01Lm4cV8yQ2tNs7XbKdR5h", "version": 2 }
    ]
  }
}
```